Leaving `organization_id` off a `GET` request to the Claude Enterprise Plugins API makes the key read the organization in which it was created. For a key that belongs to one organization and wants that organization's plugins, the query parameter can simply be omitted. The fallback depends on the key having such a home. A key with no organization of its own has no default to use, which is why it must include `organization_id` on every Plugins API read it sends.